The rule behind preserved thinking is short: thinking blocks are invalidated when earlier turns of a conversation are edited. It is relevant to anyone building on Claude Fable 5.2 (`claude-fable-5-2`), a model whose adaptive thinking is always on and can't be disabled. An application that changes past turns before sending its next request should expect the thinking blocks to be invalid afterward.